**Q: I come from the medical device side. What does Anthropic's clinical-trial-protocol skill want watched closely, and what happens when a device fails?**

Subsection 8.3.8 of the clinical-trial-protocol skill (anthropics/healthcare repository) names six device events of special interest, meaning events that need special monitoring. They are malfunctions, defined as any failure of the device to operate as intended; migration or displacement; fracture or breakage; infections related to the device, including surgical site infections; the need for removal or revision; and device-related thrombosis or embolism.

All events of special interest reach the sponsor within 24 hours. A malfunction moves faster and goes to two parties: the sponsor and the manufacturer are told immediately, and the device may have to be returned for analysis. The site documents a detailed description, the management and the outcome.